The better way to configure organization plugins in a third-party (3P) Claude Desktop deployment is `allowedPluginMarketplaces`. An administrator who finds an older plugin key in a profile but not in the configuration reference is seeing the result of a deprecation on 2026-08-04. Version 1.25927.0 dropped `organizationPluginsUrl` from the reference while continuing to honor values set with it.